Claude Opus 4.8 follows explicit design specs precisely, so specifying a concrete alternative reliably overrides its default cream-and-serif style. A spec can cover visual direction, exact hex palette, typography, corner radius, spacing, page section structure, and button hover transitions. These lines come from a landing page prompt for a supplement brand called AEFRM:

```text
Buttons should be flat and precise, with subtle hover changes using transition: all 160ms ease out where brightness and border contrast shift slightly rather than using dramatic motion.

Color palette should stay within this range:
#E9ECEC, #C9D2D4, #8C9A9E, #44545B, #11171B.
```